**Q: I keep hearing about something called Fable in Claude Code. What is it, and which version do I need?**

Claude Fable 5 is a model that Anthropic introduced in Claude Code 2.1.170. Anthropic described it as "a Mythos-class model that we’ve made safe for general use." The company also claimed at the time of that release that Fable's capabilities exceeded those of any model it had ever made generally available. Users were told to update to Claude Code version 2.1.170 for access. The changelog entry links to Anthropic's announcement at https://www.anthropic.com/news/claude-fable-5-mythos-5.